A ferry operator's timetable assistant sends Messages API requests to Claude Opus 4.8, and its developer wants to jump straight to Claude Fable 5.2 without missing a step. The work comes in two layers. First, apply the changes specific to Claude Opus 4.8. Then work through the full set of steps for moving from Claude Opus 5 to Claude Fable 5.2, treating `claude-opus-4-8` as the ID being replaced. In Python:

```python
model = "claude-opus-4-8"  # Before
model = "claude-fable-5-2"  # After
```

The Claude Opus 5 steps apply because the two Opus models share request parameters, text handling between tool calls, data retention availability and pricing. If the two layers ever give different instructions, the Claude Opus 4.8 guidance takes precedence. A service on a Claude Opus model older than Claude Opus 4.8 has extra steps in addition to these.